A Bash or Monitor tool command that Claude Code's critical-path check flags, including one Claude Code can't fully parse, can run with no prompt when two conditions hold. The session must be in `bypassPermissions` mode itself rather than plan mode, and Claude Code v2.1.311 or later must have started with `CLAUDE_CODE_EVEN_MORE_DANGEROUSLY_SKIP_PERMISSIONS=1`. The exemption reaches no further than what that check flags in those two tools. Since a delete like `rm -rf ~` can go through unasked, the variable suits only an isolated environment you are prepared to lose.